**Message threads are append-only: editing an earlier message**

A message thread, the Claude Messages API's short-lived server-side conversation (beta header `message-threads-2026-08-12`), doesn't let a later request change an earlier message. This matters for async tools: after a response that you leave out of the conversation, their handling has you change the `user` message you sent last. On a thread, make that edit in your own copy of the conversation, then replay the edited copy in a new thread.